`name` and `input` have separate jobs in a `tool_use` block from the Claude API's browser toolset (`browser_toolset_20260801`). `name` holds the member tool, that is, the individual action Claude wants performed, such as `navigate` or `left_click`. `input` holds that member tool's parameters and nothing else, so the action is never read from there. The identifying fields of a click call look like this, with `input` left out:

```json
{"type": "tool_use", "name": "left_click", "toolset_name": "browser"}
```